Productivity improvements of 3-4x on specific tasks were what teams at Brex reported after taking up Claude Code, the agentic coding solution from Anthropic. To learn how the intelligent finance platform was using the tool, Anthropic spoke with Senior Content Designer Andy Reed, Head of Data & Analytics Sumeet Marwaha, and Hércules Gimenes, who is Software Engineering Lead on the Product AI team. Those interviews became the October 30, 2025 article titled "How Brex improves code quality and productivity with Claude Code."